Trust in complex, demanding environments is what financial services requires of AI, in the view of an Anthropic executive quoted in the August 6, 2026, announcement of Millennium's digital risk analyst. The same executive predicted that Anthropic's work with the investment firm's risk teams will show how AI can inform risk managers' daily analysis. The speaker was Belinda Neal, Anthropic's Managing Director, Financial Services.